`scan-plugins` is the policy layer among the three plugin marketplace CI actions in the GitHub repository anthropics/claude-plugins-community, which its README marks as deprecated. It runs a Claude-based safety review of changed external plugins, and the review is non-blocking by default. The action needs the `contents: read` permission and uses the `ANTHROPIC_API_KEY` secret. If that secret is unset, `scan-plugins` becomes a graceful no-op.